Deepak's data pipeline joins every sharing event to the company's user table, and a share of rows never match. Some identifiers begin with "email:", and others belong to no person at all.

His pipeline assumes one kind of ID where the Claude Compliance API uses several. On the `role_assignment_granted` and `role_assignment_revoked` activities from `GET /v1/compliance/activities`, `target_id` identifies the grantee, and its meaning depends on who that is. A member, or an account outside the organization, appears by user ID. A group appears by group ID. An organization-wide grant carries the organization ID. An invitee identified only by email address gets an opaque "email:" key.

Deepak should read `target_type` first and pick the lookup accordingly. The "email:" key is opaque, so the invitee's address comes from `target_email` instead. `target_id` can also be absent or `null`.